A continuous-improvement lead remembers a similar defect from the same vendor in the past. She wants the new finding to say whether this has happened before and whether the earlier fix worked.

In Anthropic's claude-for-manufacturing plugin, the supplier-caused flag contract holds this in the `recurrence` field of its evidence block. The field is an enum marked "Degrades" rather than required, and it has four values. `first_occurrence` covers a new problem. `recurrence_prior_capa_held` and `recurrence_prior_capa_failed` cover a repeat, split by whether the prior CAPA (corrective and preventive action) held or failed. `no_searchable_history` is a separate value from `first_occurrence`, for cases with no history to search. If her earlier fix failed, the flag that `root-cause-capa` emits would carry:

```yaml
recurrence: recurrence_prior_capa_failed
```